**Worked Example: Taking a Small Service from `anthropic` 0.x to 1.x in Python**

A team maintains a Python service that calls the Claude API. Its code lives in `src/`, and the project root holds a `Pipfile`. They want to reach version 1.x of the `anthropic` SDK.

They start with `git status`, which shows no unexpected modifications, and then check the installed version:

```bash
python -c "import anthropic; print(anthropic.__version__)"
```

It prints a 0.x number, so the dependency needs a bump. Had the project been on 1.x already, they would have skipped the bump and only cleaned up the code that uses the SDK.

Although the edits they have in mind are under `src/`, the `Pipfile` counts as in scope too. Root-level manifests and lockfiles are included whenever code under them is, and the same holds for `pyproject.toml`, `requirements*.txt`, `setup.py`/`setup.cfg`, `uv.lock` and `poetry.lock`.

Their machine has no network access that day, so they cannot list published releases. They write `>=1,<2` as the requirement, which keeps the package within the 1.x major version, and note in their upgrade report that the pin has not been verified.

Once back online, they confirm the release, install it and run `mypy`. The errors line up with the call sites they had found by searching, and the fixes are mechanical; no SDK method was restructured in 1.x, so the service keeps its existing design. One module contains `import httpx` and passes `httpx` objects to the SDK. They review it by hand, because 1.x runs its HTTP layer on `httpx2`, the maintained fork of `httpx`.